**Q: My understanding is that cached tokens live outside the context window, so prompt caching effectively gives me a bigger window. Right?**

That understanding is mistaken. With prompt caching on the Claude API, a cached prompt prefix still occupies the context window, and its tokens count exactly like uncached ones. Caching changes what you pay for those tokens, and it has no effect on whether they count.

For example, a cached prefix of 60k tokens on a model with a 200k window still leaves 140k for the rest of the conversation and Claude's output. To manage space, look at server-side compaction (in beta for Claude 4.6 and later models and Claude Mythos Preview), which summarizes earlier turns, or context editing, which can clear old tool results.